The folder `capabilities/retrieval_augmented_generation/` in the anthropics/claude-cookbooks GitHub repository holds the guide "Retrieval Augmented Generation with Claude". Its README lists three items:

```
guide.ipynb
data/
evaluation/
```

The first, `guide.ipynb`, is the main tutorial notebook. Data files for examples and testing are kept in `data/`. The `evaluation/` directory contains the evaluation scripts for the guide.